**Q: If I copy Anthropic's MCP file upload sample into my connector, is it ready to ship?**

No, it covers only part of the job. The TypeScript and Python samples for the experimental `io.modelcontextprotocol/files` extension do four things: advertise the extension, require sign-in, read what a call declares, and answer the first call of an upload from Claude.

They leave out your other tools, handling of empty files, and your checks of the user's permissions, the quota, the file type, and the file size. You write those yourself. For an empty file, meaning a `size` of 0, you return no upload target. The second call is also yours to implement, through the `secondCall` function (`second_call` in Python) that you define above the sample.